**Which file wins when two Claude Code settings files disagree**

Say `~/.claude/settings.json` sets `spinnerTipsEnabled` to `false` and your team's `.claude/settings.json` turns it on. Claude Code uses the team's value in that project, because shared project settings rank above user settings. Setting the key in `.claude/settings.local.json` restores your choice, as project local ranks above shared project. JSON passed with `--settings <file-or-json>` outranks all three files for one session, and managed settings sit on top. This five-level order, where the highest level setting a key supplies its value, is Claude Code's settings precedence.